**Confirming a Claude Tag change: response body or follow-up `GET`**

There are two ways to check the result of a change made through the beta Claude Tag API for Claude Enterprise organizations, and they need different permissions on the Enterprise Admin API key. Inspecting the response to the change needs nothing extra, because that response holds the changed resource even when the key has only `write:claude_tag`, the scope for every `POST` and `DELETE` endpoint. Making a separate `GET` afterward is a read, which the write scope doesn't grant. For that, the key also needs the only other scope that gives access, `read:claude_tag`.